**Q: I'm fairly new to all this and do everything in Jupyter notebooks. How do I get my scvi-tools environment to show up as an option there?**

You register the environment as a Jupyter kernel. The scvi-tools environment reference in Anthropic's Bio-Research plugin does this in two commands: it installs `ipykernel`, then registers a kernel for your user with the name `scvi-env` and the display name "scvi-tools". For interactive plots, it also installs `matplotlib` and `seaborn`.

```bash
# Install Jupyter kernel
pip install ipykernel
python -m ipykernel install --user --name scvi-env --display-name "scvi-tools"

# For interactive plots
pip install matplotlib seaborn
```